Finance at a furniture retailer wants the new shopping assistant app's Claude spend kept apart from internal tools. The iOS lead plans to register the app under whichever workspace is handy and sort out billing after launch.

That plan fails with App Attest, the keyless authentication mode of Claude for Foundation Models, a beta Swift package for the OS 27 betas. Registering the app means creating an app integration in the Claude Console, and each integration belongs to exactly one workspace. That workspace is billed for the app's usage, and it can't be changed afterward.

The choice is made in the **Workspace** dropdown menu while creating the integration at `platform.claude.com/keys/app-integrations`, so the lead should settle it with finance first. The lead should also check one setting: App Attest doesn't work in a workspace that has Anthropic Human Review turned off.